**Q: Tool-heavy app, Claude Opus 4.1, target is Claude Fable 5.2. Short list of tool fixes specific to code that old?**

Three tool changes apply to code from Claude Opus 4.1 or earlier:

1. Upgrade the text editor, code execution and computer use tools to their latest versions.
2. Give the text editor tool the name `str_replace_based_edit_tool`, and delete whatever code relies on its `undo_edit` command.
3. Find each place where your code matches a tool call's string parameters exactly, and make the match tolerate trailing newlines.

Claude Opus 4.1 also falls inside the step groups for Claude Opus 4.5, 4.6 and 4.7 or earlier, so those apply as well. One of them concerns tools: parse tool input with a standard JSON parser.